**`/brand-voice:enforce-voice` right after generation**

`/brand-voice:enforce-voice` is a slash command in Tribe AI's Brand Voice plugin for creating content with a company's brand voice guidelines. When the plugin's guideline-generation skill has just produced guidelines, the command can use them immediately in that same conversation. It does not need to load them from the saved file, `.claude/brand-voice-guidelines.md`, because the guidelines are already present in the conversation.